**Is the Phished plugin in the Claude marketplace only an MCP connection? I assumed it didn't come with anything else.**

It comes with more than that. Phished is listed among the plugins in the Claude marketplace, where it is marked as Anthropic verified, and it provides the Phished MCP together with scripts for Claude Code. Those scripts cover three areas: reporting, simulation and risk detection. The listing describes the plugin as "Phished MCP plus reporting, simulation and risk-detection scripts for Claude Code", so the MCP is one part of the package and the scripts are the other.